After adding a Microsoft Foundry key to `.env` and restarting the containers, a brewery's developer finds that the inventory-forecasting agents behave as though the key were never set. They run on a self-hosted Claude Managed Agents server under Docker Compose.

A restart doesn't reread `.env` or `docker-compose.yml`. When giving the server a credential changes either file, this command replaces the restart:

```bash
docker compose up -d
```

The full procedure for changing the inference provider, meaning the service that receives the server's model calls, has four steps:

1. Put the provider's `inference` settings in the server's settings file.
2. Give the server that provider's credential.
3. Restart the servers, or run `docker compose up -d` on Docker Compose if step 2 changed `.env` or `docker-compose.yml`.
4. Check the provider.

The brewery's developer finished steps 1 and 2 and needs the command above for step 3.